**Q: Which tools does the Jotform Sign plugin for Claude expose? Exact names, please.**

The Claude marketplace listing for Jotform Sign, the plugin for creating, sharing, and editing e-signature documents inside Claude, shows eleven tools. In the listing's order, they are:

```
create_sign_document
display_sign_document
edit_sign_document
update_sign_document_content
get_signers
update_signer
get_signing_status
send_for_signature
list_submissions
mcp_app_request
search
```

Four of the names contain `sign_document`: `create_sign_document`, `display_sign_document`, `edit_sign_document`, and `update_sign_document_content`. Two refer to signers, namely `get_signers` and `update_signer`. The remaining five are `get_signing_status`, `send_for_signature`, `list_submissions`, `mcp_app_request`, and `search`. The listing gives these tools by name only, without parameters or descriptions.